Live results at a board-game publisher seem to know more than the event archive does. In the Compliance API's daily Security posture check, two Look into cases describe this, and both follow the placeholder rules.

In the first, the response has an `attestation` (a sign-off), while the store holds no activity for the control or only activities older than `attested_at`.

In the second, `status` is `failed` with a `null` `current_value`, while the newest stored activity is absent or its value is not `control_failed`. The store lacks an attestation as Failed. Act once when `status` leaves `failed`.

For both, read the Activity Feed again, and store and flag a placeholder, kept apart from real activities, only if nothing arrives within 15 days. On the organization's first run, store it at once with no review.